LTM P/E, the price-to-earnings ratio on last-twelve-months earnings, is calculated for each company in Phase 6 of the S&P Global plugin's `earnings-preview-single` skill. Claude divides the latest share price by the sum of the most recent 4 quarterly EPS values, and it checks `peer-eps.csv` to see which 4 quarters are available for each ticker. The skill's sample output row records the quarters that were used:

```
D,ltm_pe,24.2x,price/ltm_eps,"price=65.46,ltm_eps=2.70,quarters=Q4_2024+Q1_2025+Q2_2025+Q3_2025"
```